`validate_form.py`, a script shipped with an Agent Skill on Claude Platform, shows why bundled code saves tokens. An Agent Skill is a directory of instructions and files that Claude uses when they are relevant. When Claude runs this script, the source stays out of the context window. The only text that consumes tokens is what the script outputs, such as "Validation passed" or a specific error message. That makes the script far more efficient than equivalent code generated by Claude in the middle of the task.